Nadia's infrastructure team provisions everything through its own scripts, and she wants the private connection between Claude and their internal servers to fit that pipeline instead of the bundled setup tool.

MCP Tunnels (private beta) offers the Tunnels API for custom provisioning workflows, and it can be called directly. Every request, whether it creates, lists, rotates or archives, requires three headers: a bearer token in `Authorization`, `anthropic-version: 2023-06-01`, and the beta header `anthropic-beta: mcp-tunnels-2026-02-24`. Listing tunnels is a simple first call:

```shell
curl https://api.anthropic.com/v1/tunnels \
  -H "Authorization: Bearer $API_TOKEN" \
  -H "anthropic-version: 2023-06-01" \
  -H "anthropic-beta: mcp-tunnels-2026-02-24"
```

Nadia puts these three headers in a shared helper so that each script in her pipeline sends all of them.